Thinking has stable status on every Claude platform listed here: the Claude API, Amazon Bedrock, Amazon Bedrock (bedrock-runtime), Claude Platform on AWS, Claude Models on Google Cloud (Anthropic managed), Claude Models on Google Cloud (Google managed), and Microsoft Foundry. The feature lets Claude reason before it answers. It is eligible for zero data retention (ZDR), although restrictions apply to Covered Models.